**Users told they haven't been added to an organization**

In Claude for Government, single sign-on can succeed while a user still sees a message that they haven't been added to an organization. Accounts come into being either in advance, through SCIM, or at the moment a person signs in for the first time. What these users lack is coverage by the mechanism behind first sign-in accounts, so an administrator has to make sure that a routing rule covers them.